A learner who wants to study what AI can and cannot do, or the foundations of AI fluency, has two badge-bearing courses on those subjects in Claude Academy's "Become AI fluent" group, with one quiz apiece. The 3.5 hr course of 13 lessons is titled "AI capabilities and limitations". The 4 hr course of 14 lessons is titled "AI Fluency: Framework and foundations".